With three shell variables set (`VAULT_ID` for the vault, `CREDENTIAL_ID` for the credential inside it and `ANTHROPIC_API_KEY` for authentication), a single curl command archives a vault credential on the Claude API:

```bash
curl https://api.anthropic.com/v1/vaults/$VAULT_ID/credentials/$CREDENTIAL_ID/archive -X POST -H 'Content-Length: 0' -H 'anthropic-version: 2026-10-21' -H 'anthropic-beta: managed-agents-2026-04-01' -H "Authorization: Bearer $ANTHROPIC_API_KEY"
```

The key travels in the `Authorization` header after the word `Bearer`. The endpoint being invoked here is Archive a Credential, which is in beta.